Giving Claude direct read and write access to files stored locally is the job of an extension in the Claude plugin marketplace. With it, Claude works on the user's local filesystem itself, opening files to read them and writing files there. The extension is called Filesystem, and its listing, which has an "Add to Claude" button, is found at claude.com/marketplace/plugins/filesystem.